Users of a screenwriting app can pick a different Claude model from a dropdown in the middle of a chat. The developer considers deleting the stored reasoning whenever someone leaves Claude Opus 5.6, on the theory that the next model has no use for it.

Deleting is unnecessary, and it loses something. The stored reasoning consists of thinking blocks. Claude Opus 5.5's thinking blocks carry over to several other models, but Claude Opus 5.6's blocks don't carry over, so the API drops them from requests to other models. The app doesn't have to filter them out itself.

The developer should keep sending the full history, thinking blocks included, whichever model is selected. If the writer later switches the dropdown back, Claude Opus 5.6 can read its own blocks again, which is impossible once the app has thrown them away.